**New to this feed. I found the event for someone submitting a plugin to our organization library, but it doesn't say whether it got approved. Am I missing something?**

The outcome lives in a separate activity. In the Compliance API feed (`GET /v1/compliance/activities`), `org_library_submission_created` covers the act of submitting. Any decision on that submission, along with whether a reviewer was the one who made it, is recorded as `org_library_submission_resolved`. Both records carry the same `library_submission_id`, so take the ID from the created record and match it against the resolved ones. Fetching both types together makes that join easy:

```
GET /v1/compliance/activities?activity_types[]=org_library_submission_created&activity_types[]=org_library_submission_resolved
```